# Help desk notebook: first calls to the IP allowlist API

Five tickets from teams connecting to `GET /v1/organizations/ip_allowlist` on the Claude Admin API (beta) show how access errors differ. Errors use the Claude API error format, so the first step is to check `error.details.error_code`; values such as `current_ip` or `ip_range` sit beside it.

**Ticket 1: 404 from a hand-built request.** The header `anthropic-beta: admin-ip-allowlist-2026-10-22` was absent. Other causes are an access token without `org:admin`, a credential that doesn't match the organization type, an individual Claude Console account, or an organization that can't use the endpoints. If the header and a suitable credential don't help, contact Anthropic support. Organizations managed by a cloud platform see 403 or 404, because the endpoints are unavailable there.

**Ticket 2: 401 with a working key.** The key was scoped to a workspace. A missing or invalid credential, or one created for a parent organization and not in one of its organizations, also gives 401.

**Ticket 3: 403 with no specific code.** An Enterprise Admin API key lacked the scope. A linked account whose role can't manage the allowlist causes the same result.

**Ticket 4: 403 with a code.** Three codes appear. `ip_not_in_allowed_range` means the allowlist is on and the caller is unlisted: call from a listed address, or try later if the range was just added. `sandbox_egress_restricted` marks a Claude sandbox with restricted network access: call from outside it. `ip_allowlist_changes_disabled` means Anthropic sets the list, which is readable but can't be replaced: contact Anthropic support.

**Ticket 5: 400.** `organization_type_not_supported` indicates an unserved organization type, such as one no longer on Claude Enterprise. A plain 400 points to an invalid body, range, query parameter or `anthropic-version` header, and its message names the field.